A spreadsheet export for a food-truck collective flattens Claude events into CSV using the first record's keys as headers, so later rows lose fields or shift columns.

Every entry in the Compliance API Activity Feed's `data` array has six common top-level fields: `id`, `created_at` (an RFC 3339 string), `organization_id`, `organization_uuid`, `actor` and `type`, for example `claude_chat_created`. Use these as fixed headers. Everything else depends on the type: chat events have `claude_chat_id`, file events have `claude_file_id`. In Python:

```python
COMMON = ["id", "created_at", "organization_id",
          "organization_uuid", "actor", "type"]
extra = {k: v for k, v in activity.items() if k not in COMMON}
```

Both organization columns can be `null` for events not tied to an organization, such as activities that belong to a member's account. Where the feed copies a parent organization's activity, such as a sign-in, to a linked organization, they name the organization that received the copy.